A name used in one version of a Zoom SDK or API may differ in another version. For that reason, a team shipping a Zoom Meeting SDK integration in Unreal should check the current names before release, either in Zoom's official documentation or in the raw-docs kept in the repository. This caution comes from the Meeting SDK Unreal 5-Minute Preflight Runbook in the Zoom plugin of Anthropic's knowledge-work-plugins repository.